Rust developers who want to call the Claude API have a client library from Anthropic itself, published under the crate name `anthropic`. Running `cargo add anthropic` puts it into a project's dependencies. Anyone adopting it should plan for change, because the SDK is a public beta: as development continues, a release may break existing code and force edits. Two separate sets of terms apply. Apache 2.0 is the license of this pre-release Rust code, and the agreement you have with Anthropic governs your use of the Claude API.

```sh
cargo add anthropic
```